A recipe platform has a meal-planning agent that passes nutrition questions to a specialist agent. The developer improves the specialist's instructions, yet meal plans still reflect the old ones whenever the planner delegates.

This is how Claude Managed Agents (beta) treats references between agents. The planner names the specialist in a `predefined_agents` list, which sits under `subagents` or `workflows` in its `multiagent` block. Updating the specialist creates a new version of the specialist, but it doesn't change any agent that lists it. The planner keeps referencing the same version as before.

To delegate to the improved specialist, the developer updates the listing agent, here the planner, so that its `predefined_agents` list references the new version. If several agents list the specialist, each of them needs its own update.